When a Ruby check keeps reporting that a Claude API Message Batch is unfinished, look at the type of the value in the comparison. The Ruby SDK represents statuses as Symbols, and it does the same for result types such as `:succeeded` and `:errored`. A test against a String fails every time. Write the finished state of `processing_status` as `:ended`.

```ruby
done = client.messages.batches.retrieve(batch.id).processing_status == :ended
puts "Results can be read" if done
```